`[agent token removed]` applies to agent identity tokens and not to vault secrets. A self-hosted Claude Managed Agents server inserts that text when an MCP server simply repeats the signed JWT that names the agent. A secret stored in a vault gets no such treatment: if an MCP server echoes it back in a tool result, even unchanged, the secret stays in that result.